Four platforms let one Claude agent coordinate other agents in a single session: Amazon Bedrock (with only the `coordinator` type and no advisor models), the Claude API, Claude Models on Google Cloud (Anthropic managed), and Claude Platform on AWS. Whichever model the agent runs, the status is beta, and `managed-agents-2026-04-01` is the required beta header. The capability is called multiagent orchestration and is part of Claude Managed Agents.